Anthropic's internal knowledge index catalogs documents, discussions and events across the company, and the data team wired Claude Tag into it for its Slack analytics agent. When the agent sees a metric move, it can search the index for contemporaneous context, such as an incident opened that morning, a flipped feature flag, or a competitor announcement someone shared in a channel. The team explained in August 2026 that such answers often aren't in the data model and are frequently spread across Slack threads, incident trackers, release notes and docs.